**Glossary of names in a Claude Managed Agents tool configuration**

Several different strings are called a "name" in a Managed Agents agent definition, and each follows its own rule.

**Server name.** An MCP (Model Context Protocol) server is declared in `mcp_servers` with three required fields: `type` (always `"url"`), `name` and `url`, the endpoint on the Streamable HTTP transport. The `name` must be unique, because it is how an `mcp_toolset` entry finds its server:

```json
{
  "mcp_servers": [
    { "type": "url", "name": "linear", "url": "https://mcp.linear.app/mcp" }
  ],
  "tools": [
    { "type": "mcp_toolset", "mcp_server_name": "linear" }
  ]
}
```

**MCP tool name.** Inside an `mcp_toolset`, the `configs` array refers to individual tools by their bare name, exactly as the MCP server reports it. Setting `default_config: {enabled: false}` and then `configs: [{name, enabled: true}]` produces an allowlist. An entry may hold `name`, `enabled` and `permission_policy` and nothing else: it has no `type` field, and the web settings of `web_search` and `web_fetch` do not apply.

**Custom tool name.** A custom tool is one that your application executes. You choose its name, with three exclusions that return a 400: a name beginning with `mcp__`, a name beginning with `ant__`, and a name equal to a built-in agent tool's (`bash`, `read`, `write`, `edit`, `glob`, `grep`, `web_fetch`, `web_search`).

**Stored `ant__` name.** An agent may already hold a custom tool with the `ant__` prefix. A new session that would run with that tool is refused with a 400. The agent accepts just one kind of update: one whose `tools` array leaves that tool out.